`ignoreNullValues` on a KEDA ScaledObject decides what happens to Claude Code self-hosted runners during a full poll outage, when every orchestrator replica is disconnected. An autoscaling query gated on `claude_code_self_hosted_orchestrator_connected == 1` then returns no data. At the default `ignoreNullValues: "true"`, KEDA's Prometheus scaler reads the empty result as zero and scales in, whereas HPA holds the current replica count on a missing metric. Set the value below on the ScaledObject, optionally with a `fallback` replica floor. Self-hosted environments are in public beta on Team and Enterprise plans.

```yaml
ignoreNullValues: "false"
```